**Our lint bot comments on every PR and Claude Code's watch isn't acting on it. Fix?**

During a watch, which is Claude's ongoing work on your pull request after `/ship` or `/steward`, Claude works on your own comments and, by default, those of some reviewers. A review bot outside that group can be added. At the Claude Code prompt, type `/steward +` followed by the bot's name:

```text
/steward +my-lint-bot
```

Add only a bot that you trust. If the watch ends and you start it again with `/steward`, name the bot in that command again.